New to Claude, a C# developer on a camping-gear rental site has a string of basic questions: what to install, how to handle failures, how to let Claude check tent availability, how to show a reply as it arrives, and which model name to type.

The Messages API material in the `claude-api` skill, bundled with Claude Code, answers each one. Its SDK documentation for the project's language covers installation, quick start, common patterns, and error handling. Tool use guidance gives function-calling concepts and language-specific examples, including the beta tool runner where available; C# has it, in beta. Streaming patterns give implementation details for chat UIs and incremental display.

The skill also holds current model IDs, context window sizes, and pricing, plus detailed guidance on avoiding frequent integration mistakes. Asking Claude to build the feature with the Claude API activates the skill automatically.